Registration details are still required from a government-controlled fund, lab or enterprise, from a government-owned one, and from any separate legal entity. A public body may omit them, along with the finance figure and majority owner, and supplies a government page that names it. A public university supplies that page plus an accreditation ID, omitting finance figure, majority owner and registration number. A private university gives an accreditation ID and may omit the registration number. Government agencies ask their account team or support before starting any business check. These rules belong to Anthropic's Verification Portal application that Claude customers open from a vendor's link.